An AI impact assessment can turn up obligations a company was not yet tracking, for instance EU AI Act high-risk classification or a newly issued sector rule. Following that gap is the job of the reg-gap-analysis skill. The handoff to it is defined in aia-generation, the impact assessment skill in the ai-governance-legal plugin that Anthropic publishes in its claude-for-legal repository, and it applies only when new obligations emerged.